**Comparing the Skills in Windsor.ai for CRM & Pipeline**

The Windsor.ai for CRM & Pipeline plugin for Claude includes several skills, all of which work through Windsor.ai. They differ in the platforms they cover and in whether they are described as analyzing data, changing it, or both.

| Skill | Platforms | Described role |
|---|---|---|
| crm-insights | HubSpot, Salesforce, Pipedrive, GoHighLevel, Zoho CRM, ActiveCampaign | Reports, ranks, compares and trends CRM performance |
| crm-manage | HubSpot, Salesforce, Pipedrive, GoHighLevel | Makes confirmed changes |
| facebook-ads | Meta Ads (Facebook and Instagram ad placements) | Analyzes and manages |
| google-ads | Google Ads | Analyzes and manages |
| gohighlevel | GoHighLevel | Analyzes |
| google-analytics-4 | Google Analytics 4 (GA4) | Analyzes |

The two general skills for customer relationship management (CRM) systems differ in reach. The description of crm-insights names six CRMs, while that of crm-manage names four and does not include Zoho CRM or ActiveCampaign. The changes crm-manage makes include creating and updating HubSpot contacts and deals, creating companies, tasks and notes, and upserting contacts.

Both advertising skills combine analysis with management. The google-ads skill can pull metrics at the campaign, ad group or keyword level.

The last two skills in the table each analyze one platform. With gohighlevel, the data includes contacts, opportunities, pipeline stages, deal value, appointments and campaigns. With google-analytics-4, it is website or app analytics such as sessions, users, new users, engagement and conversions/key events.